The audio of two people speaking through Claude as a translator on a shared phone is deleted by Anthropic after their words are turned into text. A user's choice to share voice recordings does not change that deletion. What remains is a text version in the user's chat history, and those chats are not used for training. This data handling describes live translation, available in beta to Pro, Max, and Ultra plans through Claude for Android and Claude for iOS (iPhone only).